Which parts of agent development can be made repeatable, where does context matter most, and what does a builder need to inspect while the work is under way? Cresta, a customer experience AI company, learned the answers through a tool that helped its own forward-deployed team. Because that tool succeeded inside the company, the team became confident enough to offer the same capabilities to customers and partners. The tool was Conductor, the agent that builds other agents, which runs on the Claude Agent SDK.